Leila's release-notes tool asks a Model Context Protocol (MCP) server for a prompt, and the server answers that it first needs the user's GitHub username. The user has typed it in, and Leila is tempted to squeeze it into the template values because she sees nowhere else to put it.

There is a dedicated place. In MCP specification version 2026-07-28, the parameters of `prompts/get` (`GetPromptRequestParams`) inherit `_meta`, `inputResponses` and `requestState` from `InputResponseRequestParams`. The optional `inputResponses` field is a map of the client's responses to server-initiated requests, and its keys correspond to the keys the server assigned in its `inputRequests` map. If the server's key was `github_login`, this part of `params` reads:

```json
"inputResponses": {
  "github_login": {
    "action": "accept",
    "content": { "name": "octocat" }
  }
}
```

The request can also carry the optional `requestState` string. The required `_meta` and `name` fields must still be present.